**Q: For `matchApAr` in TRES, `depositAccountId` is the ID of the TRES wallet account the payment went through, right?**

No. According to the `tres-invoice-bill-matching` skill in the TRES Finance plugin for Claude Code, `depositAccountId` identifies an ERP integration account. That is the general ledger (GL) account in Xero, QuickBooks Online or NetSuite that the bill will post against, for example "Crypto Wallet – ETH" or "Cash and cash equivalents". It is not a TRES internal or wallet account. The schema's foreign key is against `schema_integrationaccount`. The value lives on `ErpBill.depositAccount` for bills and `ErpInvoice.depositAccount` for invoices, in this shape:

```
IntegrationAccountQuery { id name type value }
```

The `id` of that integration account is what goes into the `matchApAr` mutation, which links a ledger sub-transaction to an invoice or bill.